The support assistant at an online bicycle shop runs on Claude and cannot tell customers whether a frame is in stock. Priya, the developer, considered matching keywords in each message and guessing which inventory numbers to add to the prompt.

Tool use replaces that guesswork. Claude lacks current information by default, since it knows only its training data, and tool use solves this by creating a structured way for Claude to request fresh information and receive it from the application. Priya includes instructions with the customer's question on how to get inventory data. Claude analyzes the question and asks for specific details, such as the stock of one particular frame. Her server runs the database lookup and her application returns the result. Claude then writes a complete reply that draws on the customer's question and the current stock figure.